`signature_delta` is an event in a streamed Claude API response that includes thinking, and it has to be kept when the message is assembled. The SDK's helper for building the message does that for you. A message built this way holds the thinking block's signature, so sending the block back in a later request avoids this 400 error:

```text
messages.{i}.content.{j}: Invalid `signature` in `thinking` block
```